**Reviewing a PR that adds `"eager_input_streaming": True` to one of our Claude tools and touches nothing else. Safe to approve?**

Look at the parse before you approve. That field enables fine-grained tool streaming on the Claude Messages API, where a tool's input is sent as Claude generates it. The code that collects `input_json_delta` events can stay untouched, since standard and fine-grained tool streaming share one accumulation contract: concatenate the `partial_json` fragments, then parse when the block stops.

What the PR removes is a guarantee. With standard buffered streaming, the API buffers and validates each parameter value before sending it. Once the field is `true`, the server passes fragments along without validating them, and the joined string might be partial or invalid JSON. If the existing parse assumes success, ask the author to add error handling around it.